To list the DAGs on an Apache Airflow instance, trigger a run, diagnose why something failed, or manage connections from a terminal, users of the Claude marketplace's Data Engineering plugin have a built-in command-line tool. Its name is `af`, and it is integrated into the plugin listed at claude.com/marketplace/plugins/data-engineering.